**I computed recall for the "duplicate" class and figured the non-duplicate examples only count toward accuracy. This is an eval for a Claude app that spots duplicate bug reports. Right?**

The negatives have a metric of their own. In a confusion-matrix eval of a Claude app, the metrics split by label:

- On the labeled positives (your true duplicates), report precision and recall. Recall is the share of true duplicates that were caught, and precision is the share of flagged reports that were true duplicates.
- On the labeled negatives (the non-duplicates), report specificity, the share correctly left unflagged.

Add the false-positive rate and overall accuracy as separate metrics too. Without specificity and the false-positive rate, the report has no dedicated number for how the app treats reports that aren't duplicates.